**What serves Claude Code metrics on port 9464?**

The address `http://localhost:9464/metrics` is where Prometheus scrapes Claude Code metrics. On a self-hosted environment, that port is bound by the session only at runner capacity one, which is the default; above that, the scrape target is the runner's own `/metrics` endpoint, which re-exposes the counters and gauges of its sessions. The setup needs telemetry enabled and the Prometheus exporter chosen in `OTEL_METRICS_EXPORTER` before `claude` runs:

```bash
export CLAUDE_CODE_ENABLE_TELEMETRY=1
export OTEL_METRICS_EXPORTER=prometheus
```